# Pull request: switch the repository agent from Claude Opus 4.6 to Claude Opus 5.6

**Summary.** This change covers the tuning recommended for our Messages API coding agent on `claude-opus-5-6`.

**Changes**

1. *Dropped the context window header.* Claude Opus 5.6 serves its full 1M token context window with no beta header. Code that comes from Claude Opus 4.6 or Claude Opus 4.7 should stop sending one for it.
2. *Raised `max_tokens` to 128,000.* Thinking counts toward this limit (`maxTokens` in Java and PHP, `MaxTokens` in C# and Go), and a low value can cut off a long turn. The recommended starting points are 128,000 for agentic coding or 64,000 for other work at `xhigh` or `max` effort.
3. *Turned on streaming.* Responses should be streamed at those limits.
4. *Fixed the tool loop.* Claude Opus 5.6 calls server tools and client tools together more often than Claude Opus 5.5 does. Our loop appended a text reminder next to each tool result. The reply to such a mixed response has to consist of `tool_result` blocks only, or the request returns a 400 error, so the reminder is gone from those replies.
5. *Added an optional task budget.* This beta feature tells the model how many tokens it has for a full agentic loop. The flag adds the `task-budgets-2026-03-13` beta header. It is a suggested trial for code coming from Claude Opus 4.8, 4.7, 4.6, 4.5, or 4.1.

**Open item: effort**

The `output_config.effort` setting is at `medium` for now. An effort level doesn't stand for the same amount of thinking on every model, so our Claude Opus 4.6 results don't settle the choice. The test plan starts at `medium`, runs several levels on our own tickets, and compares quality, cost, and latency.